**Q: I manage our Claude Enterprise account and people here use Claude inside Excel and Outlook. Is there one place where I can check the security settings for that?**

Yes. Anthropic announced in the Claude changelog on December 16, 2026 that the security center in Claude Enterprise now covers Claude for Microsoft 365. Claude Enterprise admins can review the security controls for Claude in Excel, Word, PowerPoint, and Outlook there. Those controls appear alongside your organization's other Claude settings, so the Excel and Outlook controls you asked about can be reviewed in the same place as the rest of your Claude configuration. The change is listed for Enterprise accounts.